"What do I need to request before Monday?" asks Tomás, a producer at a small game studio. His engineer is about to embed Zoom meetings in an Unreal app, and he wants every credential ready.

The Zoom plugin in Anthropic's knowledge-work-plugins repository answers this in its Meeting SDK Unreal preflight runbook, which lists three groups of required items:

- Meeting SDK app credentials, meaning the Client ID and Secret.
- A Meeting SDK signature/JWT, generated on the backend.
- Meeting identifiers, which are `meetingNumber` and the password.

A ZAK, the credential used for host start flows, is added when needed. Because the signature has to be backend-generated, Tomás needs someone to own that server-side piece as well as the Unreal work. If the app will start meetings as host, he should also ask whether that flow needs a ZAK.